# How much prompt caching saves in a long conversation

A multi-turn conversation on the Claude API carries its earlier content as input on each new request. Prompt caching bills the repeated prefix at the cache-read price, which is lower than the input price and differs from model to model. Anthropic quantified the effect with a job that triages 20 issues, using two methods.

The first method is a direct experiment. On Claude Sonnet 5, the job ran three times with caching off and three times with caching on. The average session fell from $3.36 USD to $0.57 USD, an 83% saving.

The second method is re-pricing: take the token counts recorded in cached sessions and calculate the bill as if every input token had cost the full input price, leaving output tokens as they were. For Claude Sonnet 5.5, each session was a single conversation of 40 requests with the 5-minute cache and no pauses. The sessions averaged $0.51 USD at list prices as of October 12, 2026, and the uncached calculation gave $3.70 USD. That is 86% less, a factor of 7.3. Claude Opus 5.5, under the same cache conditions and at its default effort of `medium`, averaged $1.02 USD against $6.93 USD, which is 85% less, a factor of 6.8.

Comparing 86% with 83% could suggest that Claude Sonnet 5.5 sessions use the cache better than Claude Sonnet 5 sessions. Price explains the difference. The Claude Sonnet 5.5 cache-read price in these measurements is $0.10 USD per million tokens, and at its launch price of $0.20 USD the same token counts yield a saving of 82%. The improvement over the Claude Sonnet 5 result therefore comes from the cheaper read.